**`settings.autoMode.hard_deny` in Claude Code**

`settings.autoMode.hard_deny` is a Claude Code setting that holds rules for the auto mode classifier, the component that evaluates actions while auto mode is active. Rules placed under it block unconditionally. The user's intent does not lift the block, and allow exceptions do not lift it either. Claude Code 2.1.136, released on May 8, 2026, added the setting.